**Q: Why does my error say only "Claude Code couldn't restart. Start Claude Code again." with nothing about a saved conversation?**

That shorter wording is what Claude Code prints when it fails to restart itself and there was no conversation to reopen. A typical case is typing `/tui`, the renderer-switch command, as the very first input of a new session.

Just run `claude` again in your shell. The `/resume` step belongs to the longer version of the message, the one that includes `Your conversation is saved`, which appears when a conversation exists on disk for you to pick up.